**Which Claude API applications benefit from segmenting the prompt cache**

An agent might carry several tools, a large set of retrieved documents and a conversation that runs for many turns. Those parts of the prompt can call for separate optimization. Workloads of this kind (tool-using agent systems, retrieval-augmented generation over large document contexts, long conversations that must keep their context) fit the prompt caching pattern with multiple breakpoints. In the Claude Messages API, the developer places up to four `cache_control` markers, for example after the tools, the instructions, the retrieved context and the conversation history.